A support lead named Grace found that Claude in her team's Slack channel was remembering an outdated escalation contact. She wanted to fix the stored note directly.

The Claude Code 2.1.296 release (October 9, 2026) gave Claude Tag a place for this: the Memory tab on the Activity page, where workspace and channel memory files can be created, edited and deleted. This is available to members with the Claude Tag Admin permission, so Grace needs that permission or has to ask someone who holds it. She opens the Memory tab, finds the channel's memory file and edits the contact.

The same release changed where Claude in Slack shows its footer with the session link, model and cost. The footer appears only on Claude's newest reply in a thread, and the reply before it drops the footer. Grace should look at the latest reply for the link.